A verifier of 40 characters is too short for the Claude Platform OAuth beta, and one of 130 is too long: the `code_verifier` has to be 43 to 128 characters. The pushed authorization request (PAR) includes a value derived from it, computed as `BASE64URL(SHA256(code_verifier))` with the padding left off. That result is the `code_challenge`, and the request labels it by setting `code_challenge_method` to `S256`. The mechanism is called PKCE.